Claude Desktop on Linux is updated through the operating system's normal package updates. After a user adds Anthropic's apt repository and installs the app with the command below, new versions come along with regular system package updates.

```
sudo apt install claude-desktop
```

Anthropic described this update path on June 30, 2026, when it announced the beta for Ubuntu and Debian.